**What is FeatPaper in the Claude marketplace, and who makes it? Is it one of Anthropic's own?**

FeatPaper is a plugin in the Claude marketplace on claude.com, and its listing credits it as "Made by FeatPaper", so the maker named is FeatPaper itself and not Anthropic. Anthropic's name does appear on the listing, in the label "Anthropic verified". These are two separate pieces of information: one line names FeatPaper as the maker, and the label marks the plugin as verified by Anthropic. As for its purpose, the listing says the plugin makes documents and reports as desktop and mobile PDFs and registers them on FeatPaper.